**ngrok plugin: routing AI prompts**

The ngrok plugin's Claude marketplace listing includes two requests about AI traffic. A user can ask Claude to "route AI prompts between local LLMs and frontier models," where LLM stands for large language model. A user can also ask Claude to "failover prompts between frontier and open weight models." The pairings differ: routing is described between local LLMs and frontier models, and failover between frontier models and open weight ones.